Nadia maintains internal tooling for a logistics company. She wrote her first Claude Code plugin, put its configuration file next to the README at the top of the folder, and found that Claude Code acted as though the plugin did not exist.

The problem is the location of the manifest, the `plugin.json` file that configures a plugin. The manifest reference in the plugin-structure skill of the plugin-dev plugin (GitHub repository anthropics/claude-plugins-official) gives one required path:

```
.claude-plugin/plugin.json
```

The file must sit inside a directory named `.claude-plugin/`, and that directory must be at the plugin root. According to the reference, Claude Code will not recognize plugins without this file in the correct location. Nadia fixes it by creating `.claude-plugin/` at the root of her plugin folder and moving `plugin.json` into it.